**Q: If an earnings preview from the S&P Global plugin cites something management said on a call, a paraphrase in the appendix should be enough, shouldn't it?**

No. For claims drawn from a transcript, meaning quotes, management commentary and guidance, the earnings-preview-single skill in the S&P Global plugin (Anthropic's financial-services repository) requires the appendix row to contain the verbatim excerpt sentence. The row must also cite the transcript by its full name and give the `key_dev_id`, the identifier used to fetch that transcript. The format, followed by the skill's example:

```
"[verbatim quote]" — [Speaker], [Title]. Source: [Q# FY#### Earnings Call Transcript] (key_dev_id: [ID])

"We expect comp sales growth of 3-4% in Q4" — CEO John Furner. Source: Q3 FY2026 Earnings Call Transcript (key_dev_id: 12345678)
```